Noor's internal knowledge bot passes Claude snippets from the company wiki, some in the first message and more through later tool results. Her links keep pointing at the wrong snippet, because she restarts her numbering in each message and counts attached documents in the same list.

The fix is to follow how the Claude Messages API numbers `search_result_location` citations. Their `search_result_index` is the 0-based position of the cited item among all `search_result` content blocks in the request, in the order they appear across messages and tool results. With two such blocks in the first message and one in a later tool result, the later block has index 2.

Noor should keep one running list for the whole request and leave documents out of it, since `document_index` is counted separately. Server-side web search results are not included in this count either.